The Anthropic account team is the first contact when a Google Cloud Storage bucket's default key can't be set back, or when you want to use another key, for customer-owned storage in Enterprise Frontier Safeguards (EFS, a Claude Platform beta). Reach them before you register a new bucket with a new name and apply a new setup file from a new empty folder.